**After creation, what edits does a Claude Managed Agents session budget allow? I'm building an admin panel and need to know which buttons to offer.**

Two buttons cover it. One changes the cap, to any value strictly greater than the list cost (usage at public list rates) that the session has already consumed. The other removes the budget by sending `budget: null`. Updates accept exactly those two changes.

The remove button deserves a confirmation step, because removal is one-way: a removed budget can never be re-added to that session. An operator who wants to give a session more room while keeping a ceiling should change the cap. An "add budget" button has no use, since adding one to an uncapped session returns a 400.